**Where contentMode and tracerProvider go in the Anthropic TypeScript constructor**

*I tried `new Anthropic({ contentMode: "content" })` thinking tracing settings were top-level. Where do the OpenTelemetry settings actually belong in `@anthropic-ai/sdk`?*

They sit under one constructor option, `openTelemetry`. Inside it, `tracerProvider` names the specific OpenTelemetry tracer provider for this client, and the content mode goes one level deeper, in a `traces` object:

```typescript
import Anthropic from "@anthropic-ai/sdk";

const client = new Anthropic({
  openTelemetry: {
    tracerProvider: provider,
    traces: { contentMode: "content" },
  },
});
```

Here `provider` is a tracer provider you built earlier, such as a `TracerProvider` from `@opentelemetry/sdk-trace`. The full paths are `openTelemetry.tracerProvider` and `openTelemetry.traces.contentMode`, so `contentMode` belongs neither at the top level nor directly under `openTelemetry`.